**Design note: keeping an MCP tunnel's Compose install eligible for gap-free changes**

*Context.* Our Claude Enterprise MCP tunnel runs on a single Docker Compose host. With the standard deploy, the host accepts no new requests until open calls finish and the new tunnel client connects. The alternative brings up a second Compose project from the same directory while the first is still serving, and stops the first afterward. That alternative is available only when four conditions hold together, so we treat them as constraints on the install.

*Constraints.*

- **Services.** `docker-compose.yaml` may contain `setup`, `mcp-proxy` and `tunnel-client`, and no other service. A proposal to add one of our MCP servers to this file would cost us the method.
- **File contents.** The file must stay free of `name`, `networks`, `ports` and `container_name`, and it must have no named volume.
- **Networking.** Our MCP servers must not use the running project's Docker network, because the second project is given a separate network.
- **Capacity.** The tunnel must be below its tunnel client limit when we begin.

*Where changes enter.* Configuration edits are made to the files in `config/`, which is the first step of the gap-free procedure. New images follow a different route: the "Upgrade to a new release" procedure sets them first and then leads into the gap-free steps.

*Fallback.* When even one constraint is broken, the change ships with a gap through the standard command, run in the deployment directory:

```bash
docker compose stop tunnel-client &&
  docker compose up -d --force-recreate mcp-proxy tunnel-client &&
  sleep 5 && docker compose logs mcp-proxy
```